For a three-day esports tournament, a streaming production company wants a scheduled job that lifts Claude's network restrictions on Friday and restores them on Monday, so crews at the venue can work freely.

The Claude Admin API covers only part of that plan. Its beta IP allowlist endpoint, `/v1/organizations/ip_allowlist`, reads and replaces the same list that appears on the settings page in the Claude Console or claude.ai. It can't turn the allowlist on or off. Someone who manages the allowlist, such as an admin or owner, does that in settings.

The job can edit the list instead. It reads the current ranges with `GET`, sends them back by `POST` with the venue's range added and the `ip_ranges_version` from the read, and later sends the list without that range. Each write replaces the whole list, so every other range must be included.